**Setting a stdio server's directory and environment from the MCP Inspector**

A stdio MCP (Model Context Protocol) server may need to run from a certain directory or see certain environment variables. The MCP Inspector handles both from the command line in all three of its clients: web, CLI, and TUI. Supply each variable as `-e <KEY=VALUE>`, repeating the flag as many times as needed. Supply the process's working directory with `--cwd <path>`.